The Zoho PageSense MCP connector, listed on the Claude marketplace, can access insights from five sources: experiments, heatmaps, funnels, polls, and visitor analytics. Its listing presents this access as part of what the connector offers AI assistants that analyze and optimize website visitor behavior using natural language.